Marcus is finishing a checkout page for a bakery's online orders, written in React with DevExtreme. The "Place order" control needs a small picture beside its label and has to run code when a customer presses it, and he is unsure how to set either up.

The devextreme-button skill, part of DevExpress's Dx Devextreme plugin for Claude, is meant for this. It helps developers use the DevExtreme Button component, whose identifier is dxButton. Its description says to use it when someone asks about topics such as Button configuration, click handling and icons, which match the two things Marcus needs. The skill covers Angular, React, Vue, jQuery and ASP.NET Core Controls, so his React project is included.